A craft brewery tracks kegs and ingredients in an inventory system that is reachable as an MCP (Model Context Protocol) server. The developer connecting a Claude agent to it has written the server details and the login on one sticky note, and he assumes that both get entered in the same place.

The MCP connector in Claude Managed Agents separates them. The first half of the setup belongs to the agent: the MCP server is declared there. The second half belongs to the session: credentials come from a vault, the Managed Agents resource that holds credentials, and are injected at the session.

For the brewery, the inventory server goes into the agent's declaration and the login goes into a vault. The login then reaches the work through injection at the session.